**`mcp_tool_listing` in conversation history**

`mcp_tool_listing`, the block in which the MCP connector (beta) records a Model Context Protocol server's tools, keeps working after the response that delivered it. On the next Messages API request, the API takes the tools from that record and doesn't query the server again. Two conditions apply. The assistant message that contains the block goes back unchanged, and the request carries the same MCP beta header as before, whether that was `mcp-client-2026-09-15` or `mcp-client-2026-11-21`.